**Q: We're switching our agent from `claude-sonnet-4-6` to `claude-opus-5-5`. Does the release stage of the cloud sandbox change with the model?**

It stays the same. Cloud sandboxes in Claude Managed Agents are in beta on every model, so an agent on `claude-sonnet-4-6` and one on `claude-opus-5-5` both run in a beta sandbox. A cloud sandbox is the fresh, isolated Linux container that each session gets from a `type: cloud` environment, and its beta status belongs to the feature, whichever supported model you pick. After the switch, your requests still need the beta header `managed-agents-2026-04-01`. The status is also beta on each platform that offers the feature: the Claude API, Claude Platform on AWS and Claude Models on Google Cloud (Anthropic managed).